Binding guidance, a request for more information, or a recommendation that the full Core Maintainer group deliberate are the three possible responses once a Model Context Protocol (MCP) group's Lead has escalated a disagreement. The response comes from one individual, who should not be affiliated with the same organization as the parties in the dispute and who reports back after handling the issue. SEP-2149, created 2025-01-15 and now Final, has the Core Maintainer group choose this designated Core Maintainer.